**Q: If I run dd-meeting-prep I'm going to get a long briefing book, right? I don't have time to read one before the call.**

No, the output is a single page. The dd-meeting-prep skill, from the private-equity plugin in Anthropic's anthropics/financial-services repository, ends in a one-page meeting prep document with six parts. It opens with meeting logistics: who, when, where and duration. Objectives follow, stated as the top 3 things you need to learn from the meeting. The third part is the question list, prioritized and grouped by topic, with the must-ask questions starred. After that come benchmarks (key numbers to reference), red flags (specific items to probe) and follow-up items, which are what to request after the meeting.